**When artifact activity results come in several pages**

An ungrouped request to the Claude API's Get Artifact Activity endpoint (`/v1/organizations/analytics/artifacts`) never needs a pagination loop, because the table of counts by artifact type and sharing state is finite and arrives complete with a null `next_page`. Adding `group_by[]` multiplies that table, and only then do results paginate. To fetch the following rows, the caller passes the opaque cursor from `next_page` back in the `page` parameter, which has no valid use on an ungrouped query.